**Q: After a user chooses an MCP prompt and fills in the form, what does my client send? I assume budget goes over as a number.**

It goes as a string. A Model Context Protocol (MCP) client sends a JSON-RPC `prompts/get` request whose `params` hold the prompt's `name`, an `arguments` object and `_meta`. Prompt arguments have no types, so every value is a string, including `"3000"` and `"2"`. In protocol version 2026-07-28 the request looks like this:

```json
{
  "jsonrpc": "2.0",
  "id": 4,
  "method": "prompts/get",
  "params": {
    "name": "plan-vacation",
    "arguments": {
      "origin": "New York",
      "destination": "Barcelona",
      "departureDate": "2027-06-15",
      "returnDate": "2027-06-22",
      "budget": "3000",
      "travelers": "2"
    },
    "_meta": {
      "io.modelcontextprotocol/protocolVersion": "2026-07-28",
      "io.modelcontextprotocol/clientInfo": {
        "name": "example-client",
        "version": "1.0.0"
      },
      "io.modelcontextprotocol/clientCapabilities": { "elicitation": {} }
    }
  }
}
```

The server replies with the prompt's messages.